Jonas wanted a language model to judge the shell commands that his skills run at load time in Claude Code, so he configured an LLM prompt as the checker. Now every one of those commands is refused, including a harmless `git status`.

The event he used is `PreSkillShellCommand` (Claude Code v2.1.332 or later), which runs before injected commands, the shell commands executed while a skill loads. Claude Code can't run a `prompt` or `agent` hook on this event, and it blocks each command that such a hook matches.

To block selectively, Jonas needs a hook of type `command`, `http`, or `mcp_tool`. It must also not be async, because an async hook can't block. A regular `command` hook is the simplest replacement: his script inspects the command and exits with code 2 only when the command should be stopped.